**Pinning lab computers to their device profile**

The administrator of a shared research lab wants each workstation to run Claude Desktop exactly as the managed profile describes, whoever signs in. Some visitors belong to organizations that use the Enterprise Admin Console, and on version 2.37337.0 or later their sign-in can move a device to that configuration.

The `deploymentMode` key in the managed profile prevents this. She sets it to `3p` in a profile that says what the app connects to, or to `1p` in a profile that leaves the device on standard Claude Desktop. The app then ignores the admin console, and a workstation that already moved leaves the console's configuration at its next launch.

Devices on versions before 4.16336.0 also need `disableDeploymentModeChooser`. With `deploymentMode` set, the profile becomes the device's whole configuration, so the lab's own console settings stop applying too.